**Who do you ask, and which organization should be active?**

A developer whose colleagues already have access may only need to change organizations: log in to the Claude Console at platform.claude.com, then select the organization that holds access, provided the developer belongs to it. When no such organization exists, the request goes to the Anthropic account team. These are the two ways of reaching self-hosted Claude Managed Agents.